**`requestOptions:` on the Claude API PHP client**

`requestOptions:` is the argument through which the Claude API PHP SDK accepts its timeout and retry settings. The constructor of `Anthropic\Client` has no `timeout:` argument and no `maxRetries:` argument, so both go inside this array. It is accepted by `new Client()` for every call and by `create()` and the other methods for a single request. `maxRetries` defaults to 2. The `'timeout'` option is not enforced by the SDK, and a working timeout belongs on the HTTP client.

```php
use Anthropic\Client;

$client = new Client(requestOptions: [
    'maxRetries' => 2,  // the default
]);
```